**Two settings to check when copying a refused request**

A live sports-commentary product sends low-latency requests to Claude with `speed: "fast"` and a `fallbacks` field. After a refusal, the developer copies the body verbatim, swaps the model and attaches the refusal's credit token.

Under fallback credit, a Claude API beta (`fallback-credit-2026-07-01`) for models such as claude-opus-5-6, a verbatim copy isn't valid for these two fields. `fallbacks` must be removed from the retry. `speed: "fast"`, the fast mode setting, can be removed but not added, and it can stay only where the fallback model has fast mode.

So the commentary retry deletes `fallbacks` every time. It keeps `speed: "fast"` if the chosen fallback model has fast mode and deletes it otherwise. Had the refused request run without `speed: "fast"`, the retry could not turn it on while redeeming the token.